**`POST /databases` and `PATCH /databases/{id}`**

`POST /databases` creates a database in the Notion API. The notion-api skill in the anthropics/claude-tag-plugins repository gives its body as follows:

```
{parent:{page_id}, title, initial_data_source:{properties}}
```

The `properties` object must include exactly one property of the `title` type. `PATCH /databases/{id}` updates container-level attributes, meaning those of the database as a container for data sources: `title`, `description`, `icon`, `is_inline` and `parent`.